Before committing changes to a git-tracked file, a developer can check their net effect in Claude tokens. A positive result from this Python script means the file grew since the last commit, and a negative one means it shrank:

```python
import subprocess
from anthropic import Anthropic

client = Anthropic()

before = subprocess.check_output(["git", "show", "HEAD:CLAUDE.md"], text=True)
after = open("CLAUDE.md").read()

def count(text: str) -> int:
    return client.messages.count_tokens(
        model="claude-opus-5-6",
        messages=[{"role": "user", "content": text}],
    ).input_tokens

print(count(after) - count(before))
```

Each version passes on its own through the Anthropic Python SDK's `client.messages.count_tokens`, because the endpoint is stateless. Set `model` to the ID used for inference.